**Code review: a Create Environment body for the Claude API (beta)**

A developer in an API organization submitted this body for `POST /v1/environments`, the beta endpoint that creates a new environment:

```json
{
  "name": "",
  "scope": "account",
  "metadata": {"team": "analytics", "revision": 3},
  "config": {
    "type": "cloud",
    "networking": {"type": "limited"},
    "packages": {"pip": ["pandas"], "npm": ["typescript"]}
  }
}
```

**`name` is empty.** It is the only body parameter the endpoint requires, and it must be a human-readable string between 1 and 256 characters long. Longer explanatory text fits in the optional `description`, which allows up to 1024 characters.

**`scope` has an unsupported value.** `"account"` limits visibility to the owning account, but API organizations cannot use it and the value is rejected. Use `"organization"`, which makes the environment visible to all accounts. The parameter is optional, and its default depends on the organization type.

**`metadata` contains a number.** The field is an optional map of user-provided key-value pairs with string values, so `3` should be written `"3"`.

**`packages` conflicts with the network policy.** The keys are valid: `pip` is for Python and `npm` for Node.js, and the remaining four are `apt` (Ubuntu/Debian), `cargo` (Rust), `gem` (Ruby) and `go` (Go), each taking an array of strings. Omitting the `type` inside `packages` is fine too, since it defaults to `"packages"`. Under `limited` networking, however, `packages` requires `networking.allow_package_managers` to be `true`.

The corrected body:

```json
{
  "name": "analytics-tools",
  "scope": "organization",
  "metadata": {"team": "analytics", "revision": "3"},
  "config": {
    "type": "cloud",
    "networking": {"type": "limited", "allow_package_managers": true},
    "packages": {"pip": ["pandas"], "npm": ["typescript"]}
  }
}
```